A team that writes its own Slack bot on the Claude API gets exactly the tools and memory it programs, and nothing beyond that. Tailoring Claude's behavior without writing such code is possible with Claude Tag, the Slack app Anthropic hosts, because three customization features come with it already: custom instructions, channel memory, and routines.